At a bicycle repair chain, developer Henrik has a program that lists spare parts in stock. He wants the shop's Claude agent to be able to call it, and he needs to know what he can declare about such a homemade tool.

In the Anthropic Terraform provider, the `anthropic_beta_bedrock_agent` resource defines a Managed Agents agent on Amazon Bedrock, and a `tools.custom` entry declares a custom tool, which the client runs. The entry has four attributes, all optional in the schema: `description`, `input_schema`, `name` and `permission_policy`. They cover what the tool does, which inputs it expects, what it is called and how its calls are permitted.

Henrik fills in all four:

```terraform
tools = [{
  custom = {
    name              = "list_spare_parts"
    description       = "Lists the spare parts in stock."
    input_schema      = "{\"type\": \"object\"}"
    permission_policy = { always_allow = {} }
  }
}]
```